**Q: Our company runs Claude Code through the Claude apps gateway with a spend limit. Can I see how many actual dollars I've used? I'd also love to read the numbers for my status line.**

You can, provided the gateway is new enough. Claude Code 2.1.284 (September 28, 2026) added dollar amounts to the Claude apps gateway spend limit in both `/usage` and the status line, in a form such as "$271.40 / $500.00 spent this month". The amounts appear when the gateway itself runs 2.1.284 or later, so an older gateway is the first thing to check if you see no dollar figures. For the status line, the same release gave `rate_limits.spend_limit` three more fields: `used_usd`, `limit_usd` and `period`.